"Deploying Claude across your organization" is a guide from Anthropic about putting Claude Cowork to use across a business function. Claude Cowork is the product that connects Claude to a user's desktop and files so that it can complete tasks end to end. The guide covers three subjects: where to start, how to structure a pilot, and best practices for scaling what works.